**Configuration review: six endpoint URLs for Inference hooks**

A developer proposed these URLs for the AI security server that returns allow or deny verdicts to Inference hooks in a Claude Enterprise organization. The review predicts what **Recent errors** would show for each, and whether the error counts toward the circuit breaker, which stops enforcement after sustained server failures. In shadow mode, where a deny blocks nothing, none of them counts.

| Candidate | Problem | Error | Counts |
| --- | --- | --- | --- |
| `http://hooks.example.com/check` | Not `https://` | `DlpWebhookBlockedError` | No |
| `https://hooks.example.com:8443/check` | Not port 443 | `DlpWebhookBlockedError` | No |
| `https://10.0.4.7/check` | Host is a private IP address | `DlpWebhookDisallowedAddressError` | Yes |
| `https://localhost/check` | Host is `localhost` | `DlpWebhookDisallowedAddressError` | Yes |
| `https://internal.example.com/check` | Name resolves to a private address | `DlpWebhookTransportError` | No |
| `https://old.example.com/check` | Replies with a redirect | `DlpWebhookStatusError` | Yes |

A blocked error means that no request left Anthropic; an unparseable URL produces it too. An IPv6 address or internal IP address written as the host is disallowed just like `localhost`. The transport error also covers unresolved names, refused or reset connections, failed TLS handshakes, and network trouble on Anthropic's side. All of these carry the `webhook_error` category.

The fifth URL can mislead. Its failures raise **Failures per minute**, the 2-minute average of all webhook failures, yet never fill in **Circuit breaker tripped**.

The reviewer rejected all six and asked for an `https://` URL on port 443 on a publicly routable host, with no redirects. That server must return HTTP 200 with a valid verdict no larger than 64 KiB before the timeout. A miss on time yields `DlpWebhookTimeoutError`, and an invalid or oversized body yields `DlpWebhookResponseError`; both count toward the breaker outside shadow mode.